Fans of a long fantasy series are building a wiki, and their developer wants all 620,000 words of the books in one request to extract characters and places. His rule of thumb says a million tokens hold 750,000 words, so he expects room to spare.

That ratio describes older models. The current Claude tokenizer, the component that splits text into tokens, was introduced with Claude Opus 4.7. On it, 1M tokens is roughly 555k words or 2.5M Unicode characters, while models before it fit about 750k words in 1M tokens. A 1M-token context window on the current tokenizer is therefore too small for the whole series, which needs splitting.

Claude Haiku 4.5 would need more pieces: its 200K-token context window holds roughly 150k words, so at least five requests. All of these word counts are approximations.